**Mapping `cache_read_tokens` and `cache_creation_tokens`**

`cache_read_tokens` and `cache_creation_tokens` in Claude Code telemetry each have a counterpart in the OpenTelemetry GenAI semantic conventions. `cache_read_tokens` maps to `gen_ai.usage.cache_read.input_tokens`, and `cache_creation_tokens` maps to `gen_ai.usage.cache_write.input_tokens`. The write attribute is called `gen_ai.usage.cache_creation.input_tokens` in older versions of the conventions, so pick whichever name your backend expects.